Newly hired as a product manager at a fitness app company, Dana does not yet know how the team's feature switches are organized. She wants to see which projects and environments exist and look up metrics, all from Claude.

Two tools in the Wingify plugin for Claude fit these questions. `fe_list_projects_and_environments_tool` is the tool for listing projects and environments, and `fe_get_fme_metrics_tool` is the one named for getting FME metrics. Both carry the `fe_` prefix, which they share with Wingify's tools for feature flags, such as `fe_list_feature_flags_tool`, and for feature flag rules, such as `fe_list_feature_flag_rules_tool`. Wingify is listed in the Claude marketplace as a plugin that helps teams analyze experimentation performance, review behavior insights, and manage testing campaigns directly from Claude.